**Q: I heard Anthropic wrote something about Warp's agents getting better over time. What was that about?**

A: That is "How Warp builds self-improving agents on Claude," an article by Michael Segner published on Anthropic's Claude site on August 26, 2026. Warp is an AI-powered terminal and agentic development environment that builds on the Claude Platform. The article explains how Warp turned stateless user feedback, meaning feedback that would otherwise be lost once an agent's session ends, into a self-improvement loop for its agents. Warp did this with a framework based on Agent Skills, which are files that encode knowledge for an agent outside the raw prompt. The piece is part of a series on how startups are transforming their industries with AI.